**Q: Our infrastructure team is strong. Why wouldn't an enterprise just build on-premises AI infrastructure itself? What problem is Claude via AWS AI Factories supposed to solve?**

A: Anthropic's argument is about the cost in expertise and time. According to Anthropic, standing up the AI infrastructure required to run the most capable models in a company's own data center takes specialized expertise and years of effort, and it adds ongoing operational complexity once it exists. Anthropic says Claude via AWS AI Factories removes these barriers. Under the offering, AWS builds, deploys and operates a dedicated deployment in the customer's data center, while the customer provides the space, power, and cooling, and Claude is served through Amazon Bedrock inside the AI Factory.